**Q: I keep hearing that Brand Voice hands its heavy work to agents. Which ones does it actually ship with, and what is each for?**

Five agents come with Brand Voice, Tribe AI's plugin for Claude Cowork, each defined in a Markdown file in the `agents/` directory. Agents are the components that handle the plugin's heavy autonomous work. `discover-brand.md` is the autonomous platform search agent. `content-generation.md` handles brand-aligned content creation. `conversation-analysis.md` analyzes sales call transcripts, while `document-analysis.md` parses brand documents. The fifth, `quality-assurance.md`, performs the compliance and open questions audit, where open questions are the ambiguities that the plugin cannot resolve and surfaces for team discussion.